# A Two-Phase Plan for Checking Preserved Thinking in a Live Claude API Service

Suppose a service already handles real conversations on a model with preserved thinking, for example Claude Fable 5.1, and nobody knows whether it edits earlier turns. Such edits matter because the API checks each replayed `thinking` block against the `system`, `tools` and messages that originally preceded it. One beta header supports both phases of the investigation.

## Phase 1: observe in production

Add this header and change nothing else:

```http
anthropic-beta: thinking-binding-controls-2026-08-01
```

With `block_binding` unset, enforcement is not turned on and the model gets its usual input, so this phase is the zero-risk one. On a request that gets no error, the response's `input_transformations` array lists every block that failed the check with the type `thinking_mismatch_allowed`.

For each edit uncovered, write down its `pattern` (the cause in the API's words), where it happens in the code, which class of traffic it touches, and whether someone intended it or it crept in by accident.

## Phase 2: enforce on a test slice

Observation shows where the edits are, but the cost of enforcement is measured only by setting the field. Send test-slice requests to `POST /v1/messages` on the target model, keep the header, and use this configuration:

```json
"thinking": {"type": "adaptive", "block_binding": {"prefix_mismatch_behavior": "drop_block"}}
```

Setting `prefix_mismatch_behavior` opts that individual request into enforcement. Its `messages` array has to contain the complete conversation, including the thinking blocks replayed verbatim.